The networking mode of a Claude Managed Agents (beta) environment decides what a session can reach outside its sandbox, and there are two modes. In `limited` mode, `web_search` and `web_fetch` get through only to the hosts in `allowed_hosts`. In `unrestricted` mode, meant for jobs whose sites cannot be listed beforehand, the entire sandbox has full egress (outbound network access), not just the web tools. A sandbox in that mode should contain no secrets or sensitive files. An environment created in `limited` mode with the TypeScript SDK looks like this:

```typescript
const environment = await client.beta.environments.create({
  name: "my-dev-env",
  config: {
    type: "cloud",
    networking: { type: "limited", allow_package_managers: true, allow_mcp_servers: true },
  },
});
```